Oleksandr looks after his company's repository settings and is writing a review rule that names one colleague and one team. He can't tell which names need quote marks. In the Claude Approvals policy file, `.claude/approvals.yml`, the whole condition is one double-quoted string, and the items inside it follow their own quoting rules.

Single quotes go around a login, a branch pattern, or a whole `!` item in a list of people. A team, a `bot:` name, or a fact without a `!` takes no quotes. The login `ana-acme` is quoted here and the team `acme/payments` is not:

```yaml
if: "ALL pr/authors = ['ana-acme', acme/payments]"
```

A team gains quotes once it carries a `!`, and they wrap the `!` too:

```yaml
if: "ANY pr/authors = [humans, '!acme/interns']"
```

By the same rules, `"pr/base = 'release/**'"` quotes its branch pattern and `"ALL pr/authors = bot:dependabot"` leaves the bot name bare.